# The `claude_code.skill_activated` event

`claude_code.skill_activated` is a Claude Code OpenTelemetry event that records which skills activate and which plugin each belongs to. For a skill that comes from a plugin, it carries the attributes `plugin.name` and `marketplace.name`. By default those two attributes are left off when the plugin is neither built in nor from an official-tier marketplace; setting `OTEL_LOG_TOOL_DETAILS=1` on the exporting machines brings back the real names.